# Questions about size limits when reading a local session with the Claude Compliance API

**Which call returns a local session's transcript?**
"Retrieve local session messages," at `GET /v1/compliance/apps/sessions/local/{local_session_id}/messages`. The path parameter `local_session_id` selects the session, and the default order is oldest-first. The request headers are `anthropic-version` and an optional `x-api-key`.

**Is newest-first safe for a very large session?**
It fails more often. Pages that are too large to read return a 400, far more frequently with `order=desc`. Drop `order` and `page`, read from the first page oldest first, and follow `next_page`.

**Would retrying clear that 400?**
No. If the error occurs even on an oldest-first page, which is rare, contact Anthropic support with the value of the `request-id` response header.

**Why does a tool call's `input` fail to parse?**
A `tool_use` block, the record of a tool invocation requested by the assistant, has `id`, `name` and `input`, and `input` is a JSON-encoded string. When the block's `truncated` field is true, the string was cut mid-document and is no longer valid JSON. Sending `tool_use_input_max_bytes=-1` requests the server maximum.

**Can long message text be expanded in the same way?**
It cannot. A `text` block is subject to a fixed per-string bound of approximately 1 MiB, and no request parameter raises it.

**Does `truncated: true` on a `text` block always mean the text was too long?**
Length is one cause of four. The flag is also set when ancillary content such as citations was omitted, when the block replaces a non-text block whose content is not shown, and when the server inserted the block as an explanatory marker, recognizable by square brackets around its text.